An accounting app has an assistant equipped with several tools and a few skills. For a quick chat-only demo, the developer tries to start one conversation with every tool switched off by sending `"tools": []`, and session creation returns a 400 error.

The request uses `agent_with_overrides` in Claude Managed Agents, which replaces parts of an agent's configuration for one session. Clearing `tools` returns a 400 when the session's effective `skills` is non-empty, because skills require the `read` tool. "Effective" means the value after overrides, and here the omitted `skills` field was inherited from the agent.

Since `skills` can be cleared freely, a chat-only session clears both. In Python:

```python
session = client.beta.sessions.create(
    agent={
        "type": "agent_with_overrides",
        "id": agent.id,
        "tools": [],
        "skills": [],
    },
    environment_id=environment_id,
)
```

A demo that should keep the skills needs the `read` tool, so `tools` can't be emptied.